**Q: My first Zoom token refresh worked fine, then the next one failed using the same stored refresh token. What's going on?**

Zoom rotates refresh tokens, according to the oauth skill in the partner-built Zoom plugin from Anthropic's knowledge-work-plugins repository. A refresh token is the credential used to get a new access token without asking the user to authorize again. Every refresh returns a new refresh token, and the old one becomes invalid, so the value you stored earlier stopped working after the first refresh.

The skill says to always save the new refresh token and never reuse the old one. Its sample middleware updates both tokens in the database after each refresh:

```javascript
await updateUserTokens(userId, {
  access_token: new_access_token,
  refresh_token: new_refresh_token, // NEW refresh token
  token_expiry: now + (expires_in * 1000)
});
```